**Comparison: The Basic sysVI Workflow Model and Its Three Alternatives**

For cross-system integration, meaning integration across technologies, studies or labs, the sysVI reference in the scvi-tools skill of Anthropic's bio-research plugin shows a basic workflow and three alternatives.

**Basic workflow model.** One model covers the combined data, built with two layers, 30 latent dimensions and the `"nb"` gene likelihood, and trained for up to 300 epochs:

```python
model = scvi.model.SCVI(adata, n_latent=30, n_layers=2, gene_likelihood="nb")
model.train(max_epochs=300)
```

**Harmony plus scVI.** The reference says that combining methods can work well. PCA comes first, and Harmony then performs an initial alignment on the system label:

```python
import scanpy.external as sce

sc.pp.pca(adata)
sce.pp.harmony_integrate(adata, key="system")
```

From there, scVI can be trained on the Harmony-corrected embedding, or the Harmony representation can be used as it is.

**Covariates in scVI.** Intended for moderate system effects, this option sets `batch_key="sample"` and `categorical_covariate_keys=["system", "technology_version"]`, then builds the model with `n_latent=30`.

**Separate models.** Intended for very different systems, this is the only option of the four that trains more than one model:

```python
scvi.model.SCVI.setup_anndata(adata1, layer="counts", batch_key="sample")
model1 = scvi.model.SCVI(adata1)
model1.train()
adata1.obsm["X_scVI"] = model1.get_latent_representation()
```

The same lines are repeated for `adata2` with `model2`. The two latent spaces then need an additional alignment step, done with CCA or Harmony. Harmony thus appears in two of the alternatives: at the start, after PCA, in one, and at the end, as a way to align separate latent spaces, in the other.